Having worked out how to send instructions to a chess-club tournament agent, a developer spends an afternoon hunting for a second address that returns the history.

In Claude Managed Agents, the path already in use does both jobs, and the HTTP method sets the direction. A POST to `/v1/sessions/$SESSION_ID/events` with an `events` array delivers client events into the session. A GET on that path returns the session's events.

```bash
HEADERS=(
  -H "Content-Type: application/json"
  -H "x-api-key: $ANTHROPIC_API_KEY"
  -H "anthropic-version: 2026-10-21"
  -H "anthropic-beta: managed-agents-2026-04-01"
)

# Send
curl -X POST https://api.anthropic.com/v1/sessions/$SESSION_ID/events \
  "${HEADERS[@]}" \
  -d '{"events": [{"type": "user.message", "content": [{"type": "text", "text": "Draft the round three pairings"}]}]}'

# Retrieve
curl https://api.anthropic.com/v1/sessions/$SESSION_ID/events \
  "${HEADERS[@]}"
```

The POST form also carries `user.custom_tool_result` and `user.tool_confirmation` events. Each request includes the beta header `managed-agents-2026-04-01`.